If an admin access token has been exported but Claude Platform Admin API calls still go out with an API key, the cause is a set `ANTHROPIC_API_KEY` variable, which the SDK and the `ant` CLI prefer over a token. Running `unset ANTHROPIC_API_KEY` fixes that. From then on, within that shell, the active profile makes no difference: each call is authenticated with the value in `ANTHROPIC_AUTH_TOKEN`.